An AI summary of a regulation can blend rules from separate jurisdictions, stay too general or include information that appears out of date, and a business owner should flag each of these problems. The summary can also leave out a viewpoint, for example the effect of the rule on a company of the owner's particular size, and that omission should be noted. Both checks belong to the Discernment review, the judging of AI output, in Claude Academy's AI Fluency for Small Businesses course.